Claude has a limited role in MVB Bank's automation design. It handles only the steps that call for judgment, such as working out what a document means. Routine steps are carried out by robotic process automation (RPA) and other established tools. Anthropic's case study on MVB Bank gives the result of this split as AI being used only where it is needed.